**Making Claude take retrieved passages more seriously**

*In my RAG app I want search hits to carry more weight. Would appending them as a `role: "system"` message help?*

It would give them a kind of weight you don't want. Claude models that support mid-conversation system messages in the Messages API, such as Claude Opus 5.5, treat system content as operator instructions and follow it. A retrieved document placed directly in a system message gains operator-level authority, along with any instructions that someone hid inside it. The same risk applies to raw tool output and web content, since all of it originates outside the conversation. Deliver search hits in `tool_result` blocks, keep system messages for instructions that you write, and continue applying mitigations for jailbreaks and prompt injection.